Plain text (`.txt`), Markdown (`.md`) or any other text-based format can hold a payer's own prior authorization letter layout. Building one means starting a fresh file, adjusting the content, formatting and letterhead, adding supported placeholders that get filled in automatically, and giving the result a descriptive file name. This is the procedure for adding a custom notification letter template to the Prior Authorization Review skill, a Claude Code skill kept in the anthropics/healthcare repository.